**Q: Two headaches on our contracts team: we miss cancellation windows, and nobody can tell what a clause says anymore after a few amendments. Does claude-for-legal have anything for either?**

The commercial-legal plugin in Anthropic's claude-for-legal repository has a command for each. `/commercial-legal:renewal-tracker` tracks renewal deadlines. You can use it, for example, to see what is renewing in the next 90 days so that you don't miss a cancel-by window. `/commercial-legal:amendment-history` traces a single clause across a contract's amendments. The example that the plugin's `cold-start-interview` skill gives is a contract with three amendments, where the command shows how the indemnity clause has evolved.

```
/commercial-legal:renewal-tracker
/commercial-legal:amendment-history
```